The patch for a chart-loading bug shipped this morning, and Sofia, who looks after her company's help site, wonders whether to delete the page that warned customers about it.

According to the `/kb-article` skill in the customer-support plugin of Anthropic's knowledge-work-plugins repository, she should not take it down yet. A known issue article documents a bug or limitation with a workaround, and the skill says to update it when the fix ships and mark it as resolved. Once resolved, it stays live for 30 days for customers still searching the old symptoms. The skill also says to keep the status current, reasoning that "nothing erodes trust faster than a stale known issue article". Sofia changes the status to Resolved today and leaves the page up for 30 days.